Mariana runs a small market-research team whose company already does its cloud work on AWS. Her analysts ask Claude about recent events in their clients' industries, and she wants answers drawn from the current web, with sources attached, delivered through the cloud account the company already has.

AWS Web Search, a plugin in the Claude marketplace at claude.com/marketplace/plugins/aws-web-search, fits that need. Its listing describes it as "Current, cited web results for Claude from an Amazon-operated web index, served through your own AWS account." Three things follow for Mariana: the results are current, they come with citations, and the index behind them is operated by Amazon while the service runs through her company's own AWS account. The listing page has an "Add to Claude" link for adding the plugin.